Each December a toy store reskins its whole website in red and gold with a handwritten typeface. The developer building this year's theme has reached the login page and needs to know how much of the third-party AI sign-in control can join the makeover.

Exactly two aspects of a Claude button's look are open to change: its size, and whether it is the light or the dark version. The font, the colors and the size of the logo compared with the words are fixed, so red, gold and handwriting are all out. The developer can add `claude-button-dark` beside `claude-button` for the dark version, and can edit the `font-size` line of the button's CSS to resize it.

The button belongs to Claude Platform OAuth, a Beta Service. It is prerelease software whose endpoints, parameters and behavior can change, and it might not be suitable for production use.